The two `server-side-fallback` beta headers that work with the Claude API's `fallbacks` field differ in the values they take. `server-side-fallback-2026-07-01` accepts a list of models and also `"default"`, which leaves the choice of model to Anthropic's routing. `server-side-fallback-2026-06-01` accepts a list only, and `"default"` gets a 400 error under it. With any other `server-side-fallback` beta, sending `fallbacks` produces a 400 error.